Priya looks after sign-in for a design agency and is wiring up PingOne so her colleagues can open Claude with their work accounts. She has entered the ACS URL and Entity ID and uploaded the IdP metadata, and now PingOne wants to know which piece of each person's profile to pass along.

The SAML application for Claude in PingOne needs one mapping at this point. Under Attribute Mappings, Priya maps the `email` attribute to the PingOne Email Address attribute. This applies to Claude Team plans, Enterprise plans, and Console organizations using PingOne for single sign-on. If the agency later turns on SCIM provisioning, which is available on Enterprise plans and eligible Console organizations only, the SCIM email mapping must point at this same Email Address attribute.